**Q: Listing workspaces with the Anthropic PHP SDK: do I have to pull the whole list and pick out the few I want myself?**

Not if you know their IDs. Version 1.5.0 of the Anthropic PHP SDK (2026-11-04) added an `ids` filter to the call that lists workspaces. An earlier release, 0.55.0 (2026-10-06), added the `include_default` parameter to the same call.

On a version from 0.55.0 up to 1.4.0, you have `include_default` but not `ids`. From 1.5.0 onward, both are available when listing workspaces.